A story from Claude Opus 5.6 can appear on standard output piece by piece with one request and one loop. The loop skips every event except `content_block_delta` events carrying a `text_delta`, and writes their `event.delta.text`. The request that supplies those events is `client.messages.stream(...)` in the Claude API TypeScript SDK, called here with `max_tokens: 64000` and a single user message.

```typescript
const stream = client.messages.stream({
  model: "claude-opus-5-6",
  max_tokens: 64000,
  messages: [{ role: "user", content: "Write a story" }],
});

for await (const event of stream) {
  if (event.type !== "content_block_delta") continue;
  if (event.delta.type === "text_delta") {
    process.stdout.write(event.delta.text);
  }
}
```